**We run Claude Models on Google Cloud (Anthropic managed). I plan to give two teams their own workspaces in one project so they can't touch each other's Skills. Will that work?**

That layout won't isolate them. On this platform each Agent Skill (a package of instructions and resources for Claude) does belong to a single workspace, but access comes from IAM roles, Google Cloud's permission grants. An IAM role applies across every workspace in the Google Cloud project. Workspaces within one project therefore draw no line around who can read, use, or manage Skills. To keep the two teams' access separate, give each team its own Google Cloud project.